**Fiscal.ai on the Claude marketplace: what the connector supplies**

Fundamental data describes how a company's business performs, as shown in the financial results it reports. Public equity means the shares of companies listed on stock exchanges. Fiscal.ai, a connector on the Claude marketplace, joins the two ideas in its tagline, "Clean Public Equity Fundamental Data". According to its listing, the connector gives access to institutional-grade financial data directly within Claude.

The listing makes two claims about how the fundamentals arrive. One concerns timing: Fiscal.ai delivers fundamental metrics and ratios minutes after earnings are reported. The other concerns traceability: every figure can be verified through a direct link to the source filing, meaning the document in which the number was reported. A reader who doubts a ratio can therefore follow the link and check it against the filing.

Coverage extends past the core financials. The Fiscal.ai server also provides three further kinds of data:

- **Company-specific KPIs.** A KPI, or key performance indicator, is a measure used to track how a business is doing, and these ones are particular to an individual company.
- **Revenue segments.** These divide a company's total revenue into its component parts.
- **Adjusted metrics.** These are figures modified from their standard reported form.

The descriptions of data quality, delivery time and verifiability are those that the Fiscal.ai listing gives for the product.